Counting a PDF's pages and collecting its text takes a few lines of Python:

```python
from pypdf import PdfReader, PdfWriter

reader = PdfReader("document.pdf")
print(f"Pages: {len(reader.pages)}")

text = ""
for page in reader.pages:
    text += page.extract_text()
```

Here `reader.pages` holds the pages, so its length is the number of pages, and each page's `extract_text()` result is appended to one string. The class that opens the file, `PdfReader`, comes from pypdf. This is the library that Anthropic's `pdf` skill, in the anthropics/skills GitHub repository, uses for its quick start example.